# How to add a credential to a Claude Tag Bundle

A Bundle in Claude Tag holds credentials for the sessions that use it. These steps cover Create Bundle Credential, an endpoint of Anthropic's beta organization API.

**1. Pick the authentication type.** `BetaClaudeTagBundleCredentialAuthParam` states how a credential authenticates and carries its secret. It takes one of four forms:

- `BetaClaudeTagBundleCredentialBearerAuthParam`
- `BetaClaudeTagBundleCredentialBasicAuthParam`
- `BetaClaudeTagBundleCredentialGCPServiceAccountKeyAuthParam`
- `BetaClaudeTagBundleCredentialOAuth2JWTBearerAuthParam`

**2. Send the request.**

```
POST /v1/organizations/claude_tag/bundles/{bundle_id}/credentials
```

The secret is not tried against the service that it belongs to, so a successful create does not show that the secret works. No response returns the secret, either now or later.

**3. Send it again if the outcome is unclear.** After a timeout or a 5xx error, the same request can be repeated. If the credential was stored, the repeated request returns 409.

**4. Know what access the credential gives.** Once it is in the Bundle, sessions that use the Bundle can reach the credential's hosts and paths with any HTTP method, and Claude Tag adds the credential to those requests.

**5. Check the exceptions.** In an Anthropic-hosted environment, the behavior in step 4 does not apply to Claude's fetch tool. It also does not apply there to API requests and Git operations on GitHub.